**Does a chat that continues in the cloud get split in the export?**

*Some of our Claude Enterprise users start a chat in the unified Claude experience, and it carries on in a cloud session. Do I have to stitch two records together, and can I see what Claude did there?*

No stitching is needed. The Compliance API chat endpoints treat chats in the unified Claude experience like any other chat, so one that continues in a cloud session is returned as a single chat.

The work Claude performed shows up in each message's `content`, with some documented exceptions. A `tool_use` block gives the tool's `name` and `input`, and a `tool_result` block gives its output, matched to the call by `tool_use_id`. A `tool_result` block can also hold connector text kept in a file.